Tomás teaches piano and built a Claude Code theme with a three-note bell for finished turns and a short blip for sent messages. When he pressed the speaker button in the Claude Desktop app, he expected the bell but heard the blip, and he suspected that he had mislabeled his sounds.

His labels are fine. When a user turns on theme sound or picks a volume, the Desktop app plays one cue (a short event sound from the mod's `sound.cues`). It takes the first one that the theme defines in this order: `send`, `done`, `tool`, `compact`, `ask`, `error`. Tomás's theme has both `send` and `done`, so `send` wins. A theme with `done` but no `send` would play the bell instead. `click` isn't in that list.

Theme sound requires Claude Code v2.1.329 or later in the Code tab.